# Decision guide: which Claude Tag resource answers your question?

Claude Tag brings Claude into a team's Slack channels. It runs on Team and Enterprise plans, and it isn't available on individual plans (Free, Pro, Max, or Ultra), for third-party deployments, or to organizations with Zero Data Retention, customer-managed encryption, or the HIPAA configuration for Claude Code (local mode) and Cowork (local mode). An Owner setting it up tends to need different help at each stage.

**"Setup showed me a message and won't move on."**
Go to Setup errors on the troubleshooting page. Any message that setup can put in place of the next step is listed there with the fix that matches it.

**"I want to change something, but I don't know whether it's mine to change."**
Consult the Claude Tag settings map. Some settings belong to admins, some to channel members, and some to users, and the map lists all of them with the group in control.

**"We've launched. What now?"**
Work through the Claude Tag admin guide on Claude Academy, at academy.claude.com/tutorials/claude-tag-admin-guide. This tutorial deals with the period after launch, and its topics include access, spend, and a phased rollout.

**"What does real use look like?"**
Read about Anthropic's own deployment at claude.com/blog/ai-ci-cd-on-call. Anthropic has Claude Tag in production, where it serves as first responder when CI/CD fails.

| Your situation | Resource |
| :- | :- |
| Blocked during setup | Setup errors, on the troubleshooting page |
| Unsure who controls a setting | Claude Tag settings map |
| Planning the steps after launch | Admin guide on Claude Academy |
| Looking for a production example | Anthropic's CI/CD post |